**Terse one: multiagent Managed Agents, thread open and thread close webhooks. Which names, and what are the catches?**

The names are `session.thread_created` and `session.thread_terminated`, and each has a catch.

In a multiagent Claude Managed Agents session, a coordinator opens threads for subagents. `session.thread_created` fires when the coordinator opens a new subagent thread, and it also fires when the session's advisor is being consulted. The event therefore does not always mean that a subagent was started.

`session.thread_terminated` fires when a child completes its work or when the thread is archived. It covers child threads only. The end of the primary thread surfaces as `session.status_terminated`, so subscribe to that type as well if you need to know when the session as a whole is over.